About half the replica count, rounded up, is the recommended minimum to alert on for a fixed fleet of Claude Code self-hosted runners, the processes that run cloud sessions on your hosts. Three replicas give a value of `2`, which triggers the alert once the fleet is down to a single runner or zero. That number goes after the `<` in this Prometheus expression:

```
(count(claude_code_self_hosted_runner_info{namespace="claude-runners"}) or vector(0)) < 2
```

It is called the floor of the `ClaudeRunnersBelowFloor` alert. Team and Enterprise plans can use self-hosted environments in public beta.